**When Node can't reach an allowed host in Claude Code's sandbox**

Node code that uses `fetch` or `https` can fail to connect to a host even though the Claude Code sandbox allows that host. On macOS and Linux, version 2.1.352, released December 17, 2026, improved this case by telling Claude to try again with an environment variable set. That variable is `NODE_USE_ENV_PROXY=1`, which sandbox auto-allow began to accept as of that version.

```
NODE_USE_ENV_PROXY=1
```